**My billing spreadsheet hardcodes Claude cache reads at 10% of the input price. That's the rate for every model, isn't it?**

It isn't. The price of a prompt caching read depends on the Claude model, so your spreadsheet needs a rate per model. As a share of each model's base input price, the rates are:

- 2.5% on Claude Fable 5.2, Claude Mythos 5.2, Claude Fable 5.1, and Claude Mythos 5.1
- 5% on Claude Opus 5.6, Claude Opus 5.5, Claude Sonnet 5.6, and Claude Sonnet 5.5
- 10% on other models, such as Claude Opus 4.6

Your 10% is correct for Claude Opus 4.6, where $5 / MTok input gives $0.50 / MTok reads. Applied to Claude Opus 5.6 or Claude Fable 5.2, it would overstate the cost of cache reads.